The `/cma-onprem/` prefix remains in use after self-hosted Claude Managed Agents is upgraded from 0.16.0 or earlier. Old sandboxes still call it, and so does the console on your server. The new release calls `/cma-server/`. A proxy or firewall that already has `/cma-onprem/` rules therefore needs identical rules added for `/cma-server/`, with the existing ones left in place. Without the added rules, requests to the new release can fail.